**Q: Which integrations should I hook up so Claude Cowork can write our sprint retro and on-call handoff? Is PagerDuty required?**

PagerDuty is optional. The Claude Cowork workflow uses up to three connectors, each with its own job:

- **Linear** reads the closed cycle: what was planned, what shipped, what carried over and why.
- **Slack** pulls the team and on-call channels for context the tickets don't capture, such as why an item slipped or what happened with a 2am page.
- **PagerDuty (optional)** lists every page in the rotation, so toil is counted, not estimated.

Linear and Slack supply the core material. Add PagerDuty when you want the handoff's toil figure to come from the actual list of pages.